**Q: Everyone says to keep agent tools "abstract," but how abstract? Can I go too far?**

The word to hold onto is "reasonably." Claude Academy's course on Claude with Google Cloud's Vertex AI sets two tests for each tool you give a Claude agent. It should be general enough to be useful in multiple contexts, and specific enough to accomplish meaningful work when combined with other tools. A tool like "Create Migration" is too specialized, and Claude Code doesn't have one. A tool like `generate_image`, which creates images from text prompts, strikes the balance in the course's social media video agent: it can supply a sample image for user approval, and it works alongside `text_to_speech` and `bash` to produce a video.